**Q: If I pin a rule to one Claude Tag agent's subject, only that Slack channel gets in. Correct?**

Not always. A Claude Tag agent normally belongs to one Slack channel, and its ID is part of the subject (the `sub` claim) in the identity tokens used for Federated agent access. After a public channel is shared inside your Enterprise Grid, though, other sessions can use its agent ID, such as sessions in other public channels that were shared the same way. A rule pinned to that agent's subject then accepts tokens from all of them. Before you treat a pinned subject as a one-channel boundary, check whether the channel is a public one shared inside the Grid.